**Self-test: true or false for invoiced Linked billing apps**

Each statement concerns a Linked billing app, an app that customers link their organizations to so that it can bill them for Claude API requests. Linked billing is part of Claude Platform OAuth, which is in beta, can change and might not be suitable for production use. The app's owner has invoiced billing, meaning Anthropic invoices its API usage and it buys no prepaid credits.

**1. A newly created app is open to customers at once.**
False. It starts in testing like any other app. **Who can link** reads **Test users only** until the app is live.

**2. A test user can choose Continue without a limit.**
False. That choice isn't offered during testing. A monthly spend cap of $50 USD or less is required, invoiced owner or not.

**3. A redirect URI on `auth.example.com` blocks publishing when the homepage is `app.example.com`.**
False. The publishing rule for redirect URIs doesn't apply to an invoiced organization's app.

**4. The app can be published before client authentication is configured.**
False. Invoiced billing waives Anthropic's review, the domain proof and the homepage. Client authentication has to be set up first.

**5. A new logo uploaded to the live app is saved without clicking Save changes.**
True. The upload itself saves the change, and so does removing a logo.

**6. After that upload, the app goes to Anthropic for review.**
False. No review follows, and there's no confirmation or domain check either.

Statements 1, 2 and 4 cover what invoicing leaves in force, while 3, 5 and 6 cover what it changes.